**How many times should I bump the token limit and retry? My product-catalog JSON from Claude (OpenAI SDK, `response_format`) ends on `"length"` again and again.**

Once. When a `response_format` request through the Claude API's OpenAI SDK compatibility layer finishes with `finish_reason: "length"`, throw the output away, because the JSON can be cut short or missing. Send the request again with a higher `max_tokens` or `max_completion_tokens`.

If the second attempt also ends with `"length"`, stop resending. Compare your prompt with your schema and confirm that they ask for the same keys and values. For example, check whether the prompt asks for a product field that the schema doesn't have. On models later than Claude 5.5, `"length"` can also mean that the response doesn't match your schema.